**Keeping two benchmark runs independent in Claude**

Earlier messages can affect a benchmark result, and a second run in the same conversation would let Claude reread what it answered the first time. Giving each run its own new chat prevents both problems. In each chat, memory is switched off for that chat alone, if it is on, ahead of the first message, and both chats receive an identical prompt. This setup is taught in lesson 38, "Run it twice", of the Claude Academy course AI Fluency for Scientists (beta).